**`enabled_events` in an update request**

`enabled_events` is the array of event types that an organization webhook endpoint receives (Claude API, beta). Sent in an update, `POST /v1/organizations/webhooks/{webhook_endpoint_id}`, it replaces the endpoint's entire list. After this body, the endpoint receives these two types and no others:

```json
{
  "enabled_events": ["external_key.failed", "external_key.recovered"]
}
```

An empty array is the exception. It does not clear anything, and the endpoint retains the event types it had before.